**Q: We're moving our desktop automation agent to Claude Opus 5.5 and would rather not change the model and the tool format in the same step. Is there a halfway point?**

Claude Opus 5 is that halfway point. It accepts both computer use forms: the earlier `computer_20251124` tool and the current computer toolset, `computer_toolset_20260801`. That makes it the model on which to test the migration's request changes and agent-loop changes.

Run your agent on Claude Opus 5, switch the request to the toolset, update the loop for member-named calls and the `"toolset_name": "computer"` echo, and confirm that it works. Then move to Claude Opus 5.5, which returns a 400 for `computer_20251124` on the Claude API and Google Cloud (Amazon Bedrock still accepts it). Accepting both forms doesn't mean both at once; a single request holds only one.